Watching the session stream is enough to catch everything that subagents need from the client in a Claude Managed Agents (beta) multiagent session, even though each subagent runs in its own thread. A subagent may be waiting for a custom tool result, or for approval of a tool call under `always_ask` or under `auto` when no determination was made. Each such request is cross-posted to the primary thread, and its originating thread is named in `session_thread_id`.